Two practices improve the drift report that Claude Cowork drafts in a design system drift review. The first is adding an example to match: drop an example you like into the working folder, and Claude follows its structure and voice. The second is asking Claude to flag uncertainty by adding this phrase to the prompt:

```text
flag anything you're not confident about
```

The flags show where to look first when reviewing the draft.